**Briefing: what the action-creator skill expects of a finished action**

The email-agent demo in Anthropic's claude-agent-sdk-demos repository is a demonstration email client meant for local development, not production. Its action-creator skill directs Claude in writing action templates, reusable email operations that appear as clickable buttons in chat.

**Process.** The skill sets out five steps for a template request. Claude first clarifies the user's vendors, customers, teams and workflows, along with the parameters that vary per execution. It then writes the TypeScript file in `agent/custom_scripts/actions/`, creates it with the Write tool, and checks that all required parameters are defined. The last step is confirming with the user that the action matches their workflow.

**Specificity.** A template should be built around the user's actual vendors, customers, teams and processes. Its name should reflect the exact operation; the skill gives "send-email" as the kind of generic name to avoid. The parameter schema should be rich, stating a clear type and a description for each input.

**Repeat runs.** Idempotency is on the skill's list of best practices. When possible, a handler should be designed so that running it again is safe.

**Types.** The skill says always to import types from the correct location, which is "../types":

```typescript
import type { ActionTemplate, ActionContext, ActionResult } from "../types";
```

The handler function's return type is `ActionResult`. The runtime context, with all of the capabilities that a handler draws on, is `ActionContext`. The template's metadata and parameter schema are typed by `ActionTemplate`.